In the shell where Greta does admin work for a music-school booking platform, `ANTHROPIC_AUTH_TOKEN` is exported. She wants to run one ordinary command under her regular sign-in without closing that shell or clearing the variable.

The `--profile` flag of the `ant` CLI does this. A profile is a named, stored sign-in. With the latest version of `ant`, passing `--profile` makes API requests ignore both `ANTHROPIC_API_KEY` and `ANTHROPIC_AUTH_TOKEN`, so it is the way to use a profile while either one is set:

```bash
ant --profile default models list
```

Those requests also drop any `Authorization` or `X-Api-Key` line in `ANTHROPIC_CUSTOM_HEADERS`. These rules hold unless a key or token is piped to the command. Setting `ANTHROPIC_PROFILE=default` would not help her, because either environment credential takes precedence over a profile named that way.